A law librarian helps clinic students check their research. One of them brings in a list of a dozen suggested cases, and the librarian's first question is where each one came from.

Roadmaps built with the research-start skill, part of the legal-clinic plugin in Anthropic's claude-for-legal repository, are meant to answer that on every line. The skill tells Claude to tag each suggested citation with its origin:

- `[Westlaw]`, `[CourtListener]`, or the MCP tool name, for citations retrieved from a legal research connector
- `[web search — verify]` for citations found by web search
- `[model knowledge — verify]` for citations recalled from training data
- `[user provided]` for citations supplied by the supervising attorney or the case file

These labels tell the student which leads are raw research and which are model guesses to verify against a primary source. The skill says that citations tagged `verify` should be checked first.